Three outcomes are possible for any piece of data or feature once an organization starts using its own encryption key on Claude Platform. The data may be protected by that key, the feature may be disabled or altered, or the data may remain under Anthropic's key while the feature keeps running. The capability that produces this split is CMEK, short for customer-managed encryption keys. An organization on Claude Enterprise should consult the Enterprise coverage description, which is published apart from the Platform one.